`science` is the `product` value for Claude Science in the legacy per-user token report `GET /v1/organizations/analytics/user_usage_report`, available to Claude Enterprise organizations with a `read:analytics` API key. It does not necessarily capture every related use. Use of the Claude Science plugin in chat and Cowork can be reported under `chat`, `cowork` or `chat_cowork_unified` (Chat and Cowork unified) instead.